Which Claude Platform feature fits depends on the question being asked. If the worry is whether a large prompt fits the model's context window or stays inside the usage tier's limits, the prompt's size needs estimating before it is sent, and token counting (`messages/count_tokens`) does that. If the worry is the cost and latency of sending the same long beginning again and again, caching the prompt prefix is what helps, and that feature is prompt caching. It takes effect during message creation, not during counting.